Endex uses Claude to power an Autonomous Agent for financial firms. In Anthropic's June 23, 2025 announcement of Citations, Endex CEO Tarun Amasa said: "With Anthropic's Citations, we reduced source hallucinations and formatting issues from 10% to 0% and saw a 20% increase in references per response." He also said the feature removed the need for elaborate prompt engineering around references and improved Endex's accuracy in complex, multi-stage financial research.